Operators at Rafael's company ask for a clickable link whenever their internal agent sends a job off to run in the cloud. Rafael tried to build a URL from the helper agent's ID, then noticed that for these jobs the ID field he relied on isn't there.

The TypeScript Agent SDK supplies the link directly. When Claude Code dispatches a task to a cloud session, the `Agent` tool's result, typed `AgentOutput`, has `status: "remote_launched"`. This variant carries five fields besides the status: `taskId`, `sessionUrl`, `description`, `prompt` and `outputFile`. `sessionUrl` links to the cloud session, and `taskId` identifies it.

```typescript
import type { AgentOutput } from "@anthropic-ai/claude-agent-sdk/sdk-tools";

function cloudNotice(out: AgentOutput) {
  if (out.status !== "remote_launched") return;
  return `${out.description} (${out.taskId}): ${out.sessionUrl}`;
}
```

Unlike the `"completed"` and `"async_launched"` variants, this one has no `agentId`, so Rafael should key his records on `taskId`.